Claude Enterprise's support for Microsoft Purview sensitivity labels, which classify a company's files and email, takes three forms. First, an organization can block labeled content in the Microsoft 365 connector and in Claude for Microsoft 365. Second, it can check files uploaded to chats and projects in real time with inference hooks, which connect Claude to existing data security tools. Third, it can see labels retroactively on uploaded files in the Compliance API.